**Swapping one tool for another and explaining why: do I need separate system messages for the tool blocks and the text?**

One is enough. With mid-conversation tool changes (beta, header required) in the Claude Messages API, the `content` array of a `role: "system"` message holds `tool_addition` and `tool_removal` blocks alone or together with `text` blocks:

```json
{
  "role": "system",
  "content": [
    {"type": "text", "text": "Drafting is finished. Move on to publishing."},
    {"type": "tool_removal", "tool": {"type": "tool_reference", "name": "edit_draft"}},
    {"type": "tool_addition", "tool": {"type": "tool_reference", "name": "publish_post"}}
  ]
}
```

Each block's `tool` field is a reference of type `tool_reference`, `mcp_tool_reference` or `mcp_toolset_reference`, unless you are defining the tool in the message itself. Both names above must be declared in `tools`. The beta covers models that support mid-conversation system messages, such as `claude-opus-5-6`.